A baseline score for a Claude app should reflect every case in the eval set, run on the model that matters to the user. In `/claude-api build-eval`, producing this number belongs to the final handover step. If the pilot run happened to include all cases, it serves as the baseline; if not, the full set is run at that point. The score joins three other results the user now holds: reviewed inputs, a validated way of grading, and a script that runs.